The onboarding wiki for a solar-panel quoting tool has a blank next to "where stored data lives." The tool reaches Claude Opus 5 through Claude Models on Google Cloud (Anthropic managed), and the developer filling in the wiki suspects that a permission is hiding the option.

No permission is involved. The option is workspace geo, the workspace-level setting for data storage at rest and for endpoint processing such as code execution. On Claude Models on Google Cloud (Anthropic managed) it is not configurable: every workspace has `"us"`, and the **Workspace geo** field is absent from the Claude Console. The wiki entry is `"us"`.

Where the model runs is a separate line. Workspaces on this platform default to `"global"` inference, a read-only setting, so US-only inference takes `inference_geo: "us"` on each request.